**`AnthropicBedrock` authentication in Python and TypeScript**

The `AnthropicBedrock` client, which calls Claude on Amazon Bedrock from Anthropic's Python and TypeScript SDKs, authenticates in one of two ways. You can pass keys to the constructor, or rely on the default AWS credential providers, such as `~/.aws/credentials` or the `AWS_ACCESS_KEY_ID` and `AWS_SECRET_ACCESS_KEY` environment variables. Temporary credentials use `aws_session_token` in Python and `awsSessionToken` in TypeScript. This Python client passes its keys explicitly:

```python
from anthropic import AnthropicBedrock

client = AnthropicBedrock(
    aws_access_key="<access key>",
    aws_secret_key="<secret key>",
    aws_session_token="<session_token>",
    aws_region="us-west-2",
)
```